**Monday's Security posture run didn't show an attestation, Tuesday's calls to the Compliance API failed for that org even after retries, and Wednesday it was missing again. Does my two-in-a-row count start over?**

No. For a row 10 placeholder, the record you keep when the endpoint shows an attestation that has no matching activity in your SIEM, resolution takes two runs in a row without the attestation. A run that did not read the organization neither counts toward those two runs nor restarts them. Tuesday is therefore ignored, Monday and Wednesday make the pair, and you resolve the placeholder on Wednesday. The same treatment applies to a run on which the control's `status` is `not_evaluated`: it adds nothing to the count and resets nothing.